The science reference of the `k12-lesson-plan-creation` skill, in Anthropic's anthropics/k12-teacher-skills repository, places two requirements on all science lessons. Each must include at least one visual scaffold, accompanied by a teacher-facing rationale that justifies the choice. Each must also have realistic timing, both overall and for every section, and Claude is told not to overload the lesson.